**The Claude Code mode for exploring**

When the goal is for Claude to look around by reading files and running shell commands, Claude Code has a permission mode for that purpose. How far the exploring goes depends on what the session allows. Users of the VS Code extension or the CLI will find the mode labeled Plan, and its name among Claude Code's permission modes is `plan`.